A high school science teacher tells Claude only that he wants "something for lab worksheets." That is too vague to build on. The `skill-creator` skill, from the skill-creator plugin in anthropics/claude-plugins-official, starts the creation of a skill (reusable instructions for Claude) by understanding the user's intent, and its "Capture Intent" step lists four questions:

1. What should this skill enable Claude to do?
2. When should this skill trigger? (what user phrases/contexts)
3. What's the expected output format?
4. Should we set up test cases to verify the skill works?

Triggering means Claude deciding to use the skill. For the teacher, the answers would settle the worksheet task itself, the requests that should bring the skill into play, the form a finished worksheet takes, and whether to test it.